**Question:** We haven't signed a single EFS customer yet. Does that leave us unable to test the setup?

**Answer:** Not necessarily. A company offering Enterprise Frontier Safeguards (EFS) to its customers on Claude Platform should send test requests only after Anthropic approves its first user profile. There are two routes to that approval:

1. Onboard your first customer.
2. Use one user profile for your whole application.

The second route doesn't involve onboarding a customer, so see whether it fits your offering. The Claude Console can request approval of a whole-application profile, so create the workspace in the Console if you need it. On either route, hold the test requests until Anthropic's approval has come through.